**I've written handlers for 400, 403 and 404 on the Claude Tag Remove Slack Channel call. Is there a conflict status I've missed?**

There is one: HTTP 409. The beta Claude API endpoint `DELETE /v1/organizations/claude_tag/slack_channels/{id}`, which removes a Slack channel from Claude Tag, can respond with status 409 and the code `slack_channel_set_up_settings_conflict`.

You find that code where the endpoint's other specific codes appear, in `error.details.error_code` of the response body. Add a branch that matches status 409 with that value alongside your existing ones. The endpoint can also return the Claude API's general HTTP errors, so leave a default handler in place for anything else.